**`Read` output of type `"image"` (Python Agent SDK)**

`"image"` is the output type the `Read` tool returns for images in the Claude Agent SDK for Python. Inside `file`, `base64` holds the encoded data, `type` holds the MIME type, and `originalSize` is the file size in bytes. The optional `dimensions` object supplies sizing info for coordinate mapping, with original and post-resize pixel values.

```python
{
    "type": "image",
    "file": {
        "base64": str,
        "type": "image/jpeg" | "image/png" | "image/gif" | "image/webp",
        "originalSize": int,
        "dimensions": {
            "originalWidth": int | None,
            "originalHeight": int | None,
            "displayWidth": int | None,
            "displayHeight": int | None,
        } | None,
    },
}
```